A Claude Tag connector credential, such as the key of a service account created for Claude, is used by an org-managed agent. The credential is injected at a network proxy, and that proxy sits outside the agent's sandbox. An admin asking a service's administrator for a credential can include both points in the request to explain how it will be used.